**Too many tools, or tools too large (Claude Messages API)**

The Claude Messages API limits both the number and the size of the tools that are available after a message. Going over a limit of either kind makes the request fail with HTTP 400. The same code covers both cases, and it appears in the error and again inside its `details` object:

```json
{"error_code": "available_tools_limit_exceeded"}
```

The code to watch for is `available_tools_limit_exceeded`.